# Decision guide: what controls web fetch for Cowork in your organization

Web fetch is Claude retrieving a page to read it during a Cowork task on your computer. Organization settings can restrict it or replace its rules. Find the case that matches yours. The guide reflects the latest version of Claude Desktop, and earlier versions or cloud tasks can differ.

**Is web fetch available?** In some organizations it isn't, and Claude fetches no links at all.

**Does an admin require a prompt before each fetch?** If so, expect to approve every fetch. The **Allow all for this website** button, which normally covers later links to the same host name in the task until Claude Desktop restarts, might cover only the current link.

**Does the organization deploy Claude Desktop with its own model provider?** In that case the usual rules about which links Claude fetches freely and which it asks about don't apply. One of two things decides instead:

| Admin's setup | What decides which pages Claude can fetch |
|---|---|
| A list of allowed hosts | That list |
| A connector that fetches pages for Claude | The connector, not the list of allowed hosts |

**Are you clicking the link yourself?** Links in the preview of an HTML file that Claude wrote are a separate matter, and their behavior holds for own-provider deployments too. Clicking a website link opens the site in your browser. For certain links, such as a very long address or one leading to a Claude page, Claude Desktop first shows the full address. Choose **Open link** to go to the website or **Cancel** to stay in the file.